**Order of setup before changing EFS or Human Review**

Sequence matters when you prepare a Claude Platform workspace for your customers. Anthropic won't let you switch Enterprise Frontier Safeguards (EFS) on, or switch Anthropic Human Review off, until one prerequisite is active: the Compliance API. If either change was refused, check whether the Compliance API is still off, and turn it on if so.